**Q: There's a banner on my claude.ai/design project saying "This project can't move yet." What do I do with that?**

That banner at the top of the project appears when a standalone Claude Design project can't move to Claude even if its problem files are left out. To clear it:

1. Click "See what's in the way."
2. Fix what's listed.
3. Click "Check again."

Nothing in the project changes while it's blocked, and it keeps working in the standalone version until that site closes on December 14, 2026. Before you fix files, download the project so you have a copy of anything you remove. Fixing files requires a paid plan.